A sales director has four questions before a meeting: what the team settled on for pricing, how the new region's rollout is going, where the proposal template is, and what the travel policy says. The search-strategy skill in Anthropic's enterprise-search plugin classifies questions by type and gives each type its own priorities, so these four are treated differently.

The pricing question is a Decision query, which prioritizes conversations in chat and email and looks for conclusion signals. The rollout question is a Status query, which prioritizes recent activity, task trackers and status updates. Finding the template is a Document query, which prioritizes Drive, the wiki and shared docs. The policy question is a Factual query, which goes to the wiki and official docs first and then to confirmatory conversations.